Why does a Claude Managed Agents (beta) session still report `running` when most of its agents have stopped? The session's status is built from its threads' statuses, and a single `running` thread sets `session.status` to `running`. To find the thread responsible, list the session's threads with `GET /v1/sessions/{sid}/threads` and read each one's state, which is `running`, `idle`, `rescheduling` or `terminated`. That value is the `status` field of the `SessionThread` object.